**We're comparing options for a quality assurance assistant. What reasons did Lotte Homeshopping have for picking Claude through Sendbird?**

Anthropic's case study gives three strengths of the combination of Claude and Sendbird, a messaging platform. The first was accuracy and judgment, which quality assurance work demands when documentation and product specifications are reviewed; the case study says Claude consistently showed the precision that Lotte Homeshopping required. The second was access management: the solution handled partner access controls while ensuring complete data validation for each product, a critical requirement for the company's security framework. The third was scalability, meaning clear pathways to support expanding AI services as Lotte Homeshopping grew its implementation across departments.